A developer building an estimating tool for a construction company has already uploaded the firm's costing method and now needs a request to actually use it. Uploading is only the first half of working with a custom skill, which is an organization's own instruction package for Claude. The request has to reference it too. In the Claude Cookbook custom Skills tutorial (published October 15, 2025), the Anthropic Python SDK does this with the `container` parameter of `client.beta.messages.create`:

```python
response = client.beta.messages.create(
    container={
        "skills": [{
            "type": "custom",
            "skill_id": skill.id,
            "version": "latest"
        }]
    },
    # ... rest of message parameters
)
```

`skills` is a list, and this entry has three keys. `type` is set to `"custom"`, `skill_id` takes the `id` of the object that `client.skills.create` returned, and `version` is `"latest"`. The call is made on the beta messages client.